**`parse_tasks()`**

`parse_tasks()` is the Python function in the Claude Cookbook orchestrator-workers recipe (December 19, 2024) that converts the orchestrator LLM's XML output into a list of task dictionaries. It reads line by line, collecting `<type>` and `<description>` inside each `<task>` block. A task without a description is dropped, and a task without a type gets `"default"`. The recipe chose XML as a reliable, language-model-friendly format for structured output.

```python
elif line.startswith("</task>"):
    if "description" in current_task:
        if "type" not in current_task:
            current_task["type"] = "default"
        tasks.append(current_task)
```